**We need a number for our on-call alerts: how long does an EFS workspace keep serving requests once Sealed Safety Data can't be written?**

Up to 24 hours. In the Enterprise Frontier Safeguards (EFS) beta, Sealed Safety Data is the encrypted record of prompts, responses, and model reasoning that Anthropic writes to a bucket you own. When those writes fail, the workspace gets a grace period of up to 24 hours in which requests keep working. Once it ends, Anthropic might refuse requests to that workspace.

The grace period is the same whether your bucket is on Amazon S3 or Google Cloud Storage. Treat 24 hours as a maximum, and tell your Anthropic account team as soon as you notice the failure.